The SDK constant for Claude Opus 5.6 (model ID `claude-opus-5-6`) comes with the latest version of the Claude SDK that an application uses, so getting it means updating the SDK. One condition adds work: when the latest version is a new major version for that application, the code also has to migrate to API version `2026-10-21`.